**Decision guide: does the Infrahub plugin for Claude Code match the work?**

Three questions help a developer judge whether the Infrahub plugin, listed in the Claude plugin marketplace on claude.com, is relevant to a project.

*Is the work done in Claude Code?* The marketplace listing describes Infrahub as a Claude Code plugin, so Claude Code is the tool that it is made for.

*Is the project built on Infrahub?* The plugin's stated purpose is to support developing on top of Infrahub. A project that builds on Infrahub falls within that purpose.

*Does the job match one of the plugin's skills?* The listing names the areas that the included skills cover, and a developer can compare the job at hand against them:

- For work on schemas or objects, the plugin includes skills for both.
- When the job concerns checks, generators or transforms, each of the three is a listed skill area.
- Menus are also among the areas named.
- A developer who needs to analyze data or audit a repo will find data analysis and repo auditing on the list.
- Someone who wants concepts taught is matched by concept teaching.
- Reporting a problem in the ecosystem corresponds to ecosystem issue reporting.

Counted together, these make ten skill areas in one Claude Code plugin. Three yes answers mean that the job falls within what the Infrahub listing says the plugin supports.